**What restarts an agent that stopped at its cost cap?**

Work halted by a cost cap in Claude Managed Agents (beta) picks up again by itself once the session's budget is updated. It makes no difference to the resumption whether the update sets another cap or drops the limit permanently. The first route is a `max_list_cost` value, in cents, strictly greater than the consumed list cost. The second is `"budget": null`. Both routes presuppose a session that was created with a budget.